**Intercepting key presses in the Claude Code terminal**

A key pressed in the Claude Code terminal, whether at the prompt, inside a pane or above the prompt, can be handled three ways by a mod (extension code in a plugin): let through, taken, or exchanged for an editing or moving action. This is open to a hook that names the event, which is `ui.key`. It has existed since version 2.1.333, released November 30, 2026.